The sole developer of a houseplant-care chatbot dreads the upgrade from Claude Fable 5 to Claude Fable 5.1, picturing forty prompt templates to rework by hand. That rewrite is not the starting point. Prompts written for Claude Fable 5 should perform well on Claude Fable 5.1 without changes.

What Anthropic describes is a handful of behavioral differences, each with a prompting pattern, covering Claude Fable 5.1 and Claude Mythos 5.1 together. They are organized by symptom, so the method is to run the existing templates, observe, and apply only the pattern that matches. Examples include prose that runs long and dense, chat replies with less structure than the content needs, and answers from memory instead of a search at `low` effort. The effort comparison should be repeated, since level names don't mean the same amount of thinking across models.